**Handoff note: who does what when a team adopts Workload Identity Federation**

Adopting Workload Identity Federation (WIF) on Claude Platform takes three parties. WIF gives short-lived tokens for the Claude API to code running in CI, on a server, or in a cluster.

**The identity provider** supplies proof of what the workload is. It gives the running code a signed token, which many platforms call an OIDC token. Kubernetes, GitHub Actions, AWS, and Google Cloud can each fill this role. WIF depends on it: with no identity provider there is nothing to federate, and code on such a host uses a Developer API key.

**The organization admin** configures WIF in the Claude Console. The steps are written up per identity provider, so the admin needs to know which provider the workload uses. A team with CI on GitHub Actions and services on Kubernetes has two guides to follow.

**The workload's owner** removes the old key. This step is easy to miss, because finishing the Console setup doesn't change what the code sends. As long as `ANTHROPIC_API_KEY` remains set, the Claude SDK and the `ant` CLI keep using that key and don't look for WIF. A CLI sign-in is passed over in the same way. The owner does two things:

1. Unsets `ANTHROPIC_API_KEY` in every place the code runs.
2. Checks which credential the CLI uses now:

```bash
ant auth status
```

**To send the admin:** the name of the identity provider for each workload.

**To send back to the owner:** confirmation that setup is done, so the variable can be removed.